To replace a tunnel's connector token with a new one through the Claude API, send a `POST` request to the tunnel's `rotate_token` path: `/v1/tunnels/{tunnel_id}/rotate_token`. The new token value comes back in the response. This operation is called Rotate Tunnel Token, and it belongs to the Tunnels API. Because that API is in research preview, the request has to carry the header `anthropic-beta: mcp-tunnels-2026-06-22`, and changes can arrive with no deprecation period.